**Q: I'm new to auto mode in Claude Code. It blocked a command, and Claude just stopped. Can I approve that one command somehow?**

You can. Claude Code 2.1.347 (December 14, 2026) added a prompt that lets you allow an action that auto mode blocked. The prompt is shown when Claude stops without that action. For a command in the terminal, there are two key sequences:

- `ctrl+x y` always allows the command.
- `ctrl+x o` allows it once.

Version 2.1.348 (December 15, 2026) improved the prompt further: commands with pipes or `&&` became possible to allow for the session, not just once. Run `claude --version` to see which version you have installed.